`memory_20250818`, `bash_20250124`, `text_editor_20250728`, `text_editor_20250124`, `browser_toolset_20260801` and `wait_20261101` identify five client tools on the Claude API: memory, bash, text editor (two versions), browser use and wait. For a client tool, Anthropic defines the schema and your application executes the calls. None of these types needs a beta header. The wait tool is part of async tools, and model support varies by tool and by tool version.